`iosSimulatorEnabled` is a setting for third-party (3P) deployments that Claude Desktop added in v19.9903.0 (2026-12-10). It is off by default. When turned on, it shows the iOS Simulator in Code on computers running macOS 15 or later with Xcode. Administrators should know that Claude's simulator tools run outside Code's sandbox.